`tool.success` is missing from a tool's span and its log record when the Claude for M365 task pane closes while the tool is still running; the add-in tries to send that span to the custom OpenTelemetry collector on a best-effort basis. The tool's input is recorded when the tool starts and sent when the tool's span ends. It therefore reaches the collector even if the user then declines a change the tool asks to make, or never sends the draft.